**Q: Claude Code won't launch in my Linux container when I pass `--dangerously-skip-permissions`. The container runs as root. Related?**

Yes, that explains it. On Linux and macOS, Claude Code refuses to start with `--dangerously-skip-permissions` when it is running as root. The flag makes Claude act without asking you first, apart from the actions that no permission mode auto-approves.

The fix is to run the container as a non-root user. The same rule covers the other places where such sessions belong: a virtual machine or the sandbox runtime must also be run as a non-root user. Keep the session inside one of those environments, so that file tools, MCP servers, and hooks stay within the isolation boundary.